**`canUseTool` doesn't see calls that were already approved**

The `canUseTool` callback in the Claude Agent SDK handles tool calls that still need approval. Calls approved by an allow rule, by `acceptEdits` mode or by `bypassPermissions` mode silently skip the permission checks written in that callback. An app that must inspect those calls should use a `PreToolUse` hook, because the hook runs for them too. For example, listing `Edit` as an allow rule means most edits never reach `canUseTool`, yet a `PreToolUse` hook still runs for them.